Model support for parallel tool use, in which one Claude API response contains several tool calls, covers these IDs by family:

- Fable: `claude-fable-5-2`, `claude-fable-5-1`, `claude-fable-5`
- Mythos: `claude-mythos-5-2`, `claude-mythos-5-1`, `claude-mythos-5`, `claude-mythos-preview`
- Opus: `claude-opus-5-6`, `claude-opus-5-5`, `claude-opus-5`, `claude-opus-4-8`, `claude-opus-4-7`, `claude-opus-4-6`, `claude-opus-4-5-20251101`
- Sonnet: `claude-sonnet-5-6`, `claude-sonnet-5-5`, `claude-sonnet-5`, `claude-sonnet-4-6`
- Haiku: `claude-haiku-5-5`, `claude-haiku-4-5-20251001`

The total is twenty supported model IDs across five families.